**Spending limits in Claude Managed Agents**

An agent that works through a long task accumulates charges as it goes. Claude Managed Agents, a beta that uses the header `anthropic-beta: managed-agents-2026-04-01`, bounds those charges with an optional object named `budget`. A budget is a hard cap on a session's list-priced spend, where a *session* is one run of an agent in an environment.

The object appears in the CreateSession request body:

```json
"budget": {
  "type": "limit",
  "max_list_cost": { "amount": "2500", "currency": "USD" }
}
```

This cap is $25.00. The `amount` is a string holding an integer, and it counts minor units of the currency, which means cents. A five-dollar cap is therefore written `"500"`. The only accepted `currency` is `USD`.

Timing matters as much as the unit. For a session, the field is create-only. A later session update may change the budget or remove it, but an update cannot attach a budget to a session that has none.

A *deployment* fires sessions on a schedule, and its CreateDeployment request supports optional session configuration in the same way CreateSession does, including `resources`, `vault_ids` and `budget`. The deployment's budget is copied onto each session that it fires, so `"2500"` on a deployment gives every fired session a $25.00 cap.

Deployments are also more forgiving about when the cap is set. A deployment with no budget can be given one later, and a deployment whose budget was cleared can have one added again. Sessions permit neither addition.